**Deleting `ANTHROPIC_API_KEY` or `CLAUDE_CODE_OAUTH_TOKEN` at uninstall**

The `ANTHROPIC_API_KEY` or `CLAUDE_CODE_OAUTH_TOKEN` secret should be deleted from the repository as part of uninstalling the Claude Code GitHub Action. If the secret was shared across repositories, it must also be removed from the organization-level Actions secrets. Removing the secret does not invalidate the credential that it held. Retiring an API key entirely takes one more step, which is to delete the key in the Claude Console at platform.claude.com.